**A role for engineers who need traces, files, and keys**

Consider an engineer who must look at session traces and download files in the Claude Console, and who also handles API keys, webhook endpoints, vaults, and credentials. All of that falls under one role, Developer. A person holding it can additionally see MCP tunnels, review usage and cost data, and work in both Claude Code and the playground.